**Q: I'd like to see requests flowing through our Claude Code self-hosted Agent Proxy. Where does it log, and why do some connections I expected never show as completed?**

The proxy writes JSON lines to standard error, or to the file that `SELF_HOSTED_AGENT_PROXY_LOG_FILE` names. Search for `agent_proxy_forward_complete`: one such line appears for each request that the proxy reads and finishes forwarding.

Two kinds of traffic are exceptions:

* GitHub traffic that the proxy relays
* WebSocket connections to the Anthropic API

A missing `agent_proxy_forward_complete` line for either of those doesn't show that forwarding failed, so use other requests for this health check.